**Annotated listing: `inference_geo` in the Anthropic Python SDK, line by line**

The Messages API call below asks Claude Opus 5.6 for a summary and chooses where model inference runs.

```python
client = anthropic.Anthropic()

response = client.messages.create(
    model="claude-opus-5-6",
    max_tokens=1024,
    inference_geo="us",
    messages=[
        {"role": "user", "content": "Summarize the key points of this document."}
    ],
)

for block in response.content:
    if block.type == "text":
        print(block.text)
print(f"Inference geo: {response.usage.inference_geo}")
```

**`model="claude-opus-5-6"`.** The parameter is supported on Claude 4.6 and later models, which includes this one.

**`inference_geo="us"`.** This is a plain keyword argument of `messages.create`, at the same level as `model`, `max_tokens` and `messages`. It corresponds to the `inference_geo` parameter of `POST /v1/messages` and affects this request alone. With `"us"`, inference runs only in US-based infrastructure. The alternative, `"global"`, is the API's default value and suits calls that want optimal performance and availability from any available geography.

**If that line were deleted.** The request would take the workspace's `default_inference_geo`, the fallback for calls that omit the parameter. A per-request value and a workspace default are the two ways to set inference geo in the Messages API. Deleting the line therefore yields whatever the workspace default is, which might be either value.

**The loop.** It prints the text blocks of the reply and has nothing to do with geography.

**`response.usage.inference_geo`.** The response reports where inference actually ran, in the same `usage` object that holds `input_tokens` and `output_tokens`. For this call the expected output is `Inference geo: us`. The field is most informative when the request relied on the workspace default.